**Replaying or muting during Claude's live translation**

*We were in a loud café and I missed what Claude said. Is there a way to hear it again? And can I mute for a second when I talk to the waiter?*

You can do both. To hear a translation again, touch and hold it on the screen, then tap "Read aloud." To mute, tap the microphone button.

These controls are available during a live translation, the in-person feature where you and someone who speaks another language share one phone and Claude shows and speaks each translation. It is in beta on Pro, Max, and Ultra plans, in Claude for iOS (iPhone only) and Claude for Android.